**Q: I assumed a reply from Claude was one long string. So where does a tool call show up in a Messages API response?**

A Messages API response is made of content blocks, often just called blocks, rather than a single string. Each stretch of Claude's text gets its own block, and each tool call gets its own block too. You can recognize a tool call by its type, which is `tool_use`. If Claude writes a sentence and then calls a tool named `lookup_project_status`, the response has one block for the sentence and a `tool_use` block for the call. Current models as of September 2026 can also add thinking blocks.